**IRSA is working fine in our EKS pods, so why does the Claude API federation setup want a second projected token? Seems redundant.**

The two tokens have different audiences. The one injected by IAM roles for service accounts (IRSA) carries `aud: sts.amazonaws.com` and exists for AWS calls; it must not be reused for Anthropic's Workload Identity Federation exchange. Your federation rule matches the audience `https://api.anthropic.com`, so project a dedicated service-account token for it in the Pod spec:

```yaml
volumes:
  - name: anthropic-token
    projected:
      sources:
        - serviceAccountToken:
            audience: https://api.anthropic.com
            expirationSeconds: 600
            path: token
```

Mount that volume at its own path. Skipping this step leads straight to the most common EKS-side cause of a failed exchange: a token whose `aud` does not match the rule.